`claude plugin eval` is a Claude Code shell command (v2.1.269 or later) that runs a plugin against a suite of test cases and scores the results. A case consists of a realistic prompt and one or more graders. Each grader is a pass/fail check on what Claude produced: a regex matched over the reply, a check that a particular tool was called, or a rubric that a second model uses to judge the reply.

```bash
claude plugin eval .
```